**Q: Curious more than annoyed: Claude Sonnet 5.5 implemented my function and also threw in tests laid out just like our existing ones. Did I trigger some setting by accident?**

No setting caused it. When coding, Claude Sonnet 5.5 tends to add tests, documentation, and small supporting files that match the conventions of the repository, even when the request doesn't mention them. This happens at every effort level (the control for how much the model thinks), and it happens more as effort goes up. The change you asked for stays close to your request, and the extras sit alongside it. Most teams will welcome them. If yours prefers only the explicitly requested changes, a system prompt instruction can tell the model to leave them out.